Safety Cases in Enterprise Frontier Safeguards (EFS) are reviewed by the customer's team when the customer holds their own bucket. That team can read them. For the platform, the business that sends the customer's Claude traffic, this has a consequence: Safety Cases show part of the prompts and instructions that the platform put into that traffic, even though the stored copy of those prompts and instructions is encrypted.